**Q: My card got declined when I tried to pay for Claude. Can Anthropic just tell me what the bank's reason was?**

Not in any detail. When a card is declined on a Claude purchase, Anthropic doesn't receive detailed information from the issuing bank (the bank that gave you the card) about the specific reason. That means the issuing bank is the place to ask. Reach out to it directly and ask why the transaction was declined. The bank may be able to give you additional information or insight that helps you resolve the problem, such as something to correct before you try the payment again.